To report unacceptable behavior in Anthropic's Claude for Legal project, a person who experienced or witnessed it contacts a project maintainer directly through GitHub, or opens an issue when the report does not need to be private. The project says that every report will get prompt review and as much confidentiality as the reporting channel allows. These instructions come from the Code of Conduct of the GitHub repository anthropics/claude-for-legal, under its "Reporting" heading.